To let Claude Opus 5.6 call a weather tool from C# without writing the request and response cycle by hand, pass three things to the SDK's beta tool runner: the request parameters, the tool list and an iteration limit. The Claude API's C# entry point for this is `client.Beta.Messages.ToolRunner`, and the object it returns is consumed asynchronously, one message per iteration. The example assumes an existing tool named `getWeatherTool` and caps the loop at 10 iterations.

```csharp
var runner = client.Beta.Messages.ToolRunner(
    new MessageCreateParams
    {
        Model = Model.ClaudeOpus5_6,
        MaxTokens = 1024,
        Messages = [new BetaUserMessageParam { Content = "What's the weather in Boston?" }],
    },
    [getWeatherTool],
    maxIterations: 10
);

await foreach (var message in runner) { /* loop body */ }
```